The maintainer of a recipe-digitizing app inherits a TypeScript cleanup job that still attaches `files-api-2025-04-14` to every request about stored cookbook PDFs. She wants to know whether new code has to carry that header too.

It does not. The Claude Files API, which holds uploaded files for use in Messages API requests, is out of beta. In the Anthropic TypeScript SDK, listing files, retrieving metadata, deleting and downloading are all called on `client.files` with no beta header. The condition is the SDK version: it must be 0.119.0 or later, so she checks the installed `@anthropic-ai/sdk` first.

```typescript
import Anthropic from "@anthropic-ai/sdk";

const client = new Anthropic();

const meta = await client.files.retrieveMetadata("file_011CNha8iCJcU1wXNR6q4V8w");
console.log(meta.filename, meta.size_bytes);
```

The same plain client serves `client.files.list()`, `client.files.delete()` and `client.files.download()`.